**Q: Where does Claude Code look for a custom agent when I resume a session from a different directory?**

It searches up to two places, in order. First comes the session's original directory, but only when you have trusted that workspace. After that it searches the directory you are resuming from.

If it finds no agent by that name, the session resumes with the default tools, the agent's tool restrictions stop applying, and a warning says the agent is no longer available. The warning names only the directories Claude Code actually searched, as in `no agent by that name in /home/you/project`.

For a project-scoped agent in an untrusted original directory, run Claude Code there once, accept the trust dialog, and resume again.